A value like `C05HJKL6MNP` is Slack's channel ID, and it is the wrong one to send when changing Claude's settings for a channel that is already registered. The right one looks like `slch_011CZkZmRt4vNq8sHbYw2KdX` and comes back in the `id` field at setup. Holding such an ID says nothing about Claude's presence in Slack, since setup only creates the ID and saves settings. This is how channel setup works in the Claude Tag API (beta, Claude Enterprise only), which manages Claude Tag, Claude's Slack teammate role.